One failed dynamic workflow run is enough to make self-hosted Claude Managed Agents 0.18.0 or earlier reject the migrated database in a rollback, since starting the run is what counts. A second event has the same lasting effect: a moment when every server carried `skills.store` simultaneously, even if the setting is gone today. If no agent has started a workflow run yet, you can stop the first one from happening by setting `workflows.enabled` to `false` now.